**Q: I spend a lot of my week digging through bad calls. Does Vapi's Composer help with debugging, and how have Vapi's own people used it?**

According to the Claude case study on Vapi, the Claude-powered Composer assistant can read call transcripts, diagnose why a call went wrong, and suggest or apply a fix directly. The case study said this compressed hours of debugging into minutes. Vapi's solutions engineers also stood up customer-specific demo agents in real time during prospect calls. In one instance, a customer flagged a configuration option that was exposed in Vapi's API but had no UI yet. A team member asked Composer to make the change, and it updated the configuration through the underlying API, so nobody had to wait for a UI to ship.